A `model_request_failed_error` event can mean that the Messages API refused async tools, either for the thread's model or for your organization. It appears on the stream of a running Claude Managed Agents session with async tools (beta, header `managed-agents-2026-04-01`). Interrupt the agent to end its open scripts, and then create a new session without async tools. If the model is the cause, the new session can use a supported model instead. Other failed model requests have the same error type.